An engineer on a spreadsheet-assistant product wonders how much it really costs to change how hard Claude works partway through a session. A colleague guesses the penalty is rare and small.

There is a direct measurement. A raw-API probe on a current top-tier Claude model compared requests that switched the top-level effort with requests that kept it. The full prompt prefix was re-billed on 3 of 3 effort switches. It was re-billed on none of 9 same-effort continuations.

The result fits how the Messages API behaves: top-level effort shapes the rendered prompt, so a mid-conversation change can invalidate all or part of the prompt cache. In that probe, the loss was the whole prefix each time. The engineer can run the same comparison on the assistant's own model, watching `cache_read_input_tokens` after switches and after same-effort turns, and should re-verify cache health after any effort decision.